**Shortest curl that gets per-user token numbers from the old Claude Enterprise report?**

This one calls the legacy Get Per-User Token Usage endpoint with only a start date:

```bash
curl -G https://api.anthropic.com/v1/organizations/analytics/user_usage_report \
    -H 'anthropic-version: 2026-10-21' \
    -H "Authorization: Bearer $ANTHROPIC_API_KEY" \
    -d 'starting_at=2026-09-01T00:00:00Z'
```

Set `ANTHROPIC_API_KEY` to a key with the `read:analytics` scope, in an organization on a Claude Enterprise plan. Since no `group_by[]` or `bucket_width` is sent, you get one row per user, sorted by default on `total_tokens`. If you are building something new rather than maintaining an existing script, call `GET /v1/organizations/analytics/usage` in the Usage and Cost Analytics API instead.